Enterprise Frontier Safeguards (EFS) is a beta offering that provides Zero Data Retention (ZDR) to eligible organizations using Claude's most capable models, such as Claude Fable 5.2. Under EFS, Anthropic doesn't retain your prompts and responses. Sealed Safety Data, an encrypted record of prompts, responses, and model reasoning, is instead written to storage that you own. EFS is made available under your agreement with Anthropic, for example the Internal use only terms, the Commercial Terms of Service, and the Service Specific Terms.